`build-guide` is a skill in Legal Clinic, a plugin in the Claude marketplace. It helps a clinic supervisor author a practice-area guide, and that guide configures how the plugin's student-facing skills behave. Among the things the guide sets are intake questions, review gates, cross-plugin checks and the pedagogy posture, for which the listing names three options: assist, guide and teach.